**Seeing edits and commands before Claude Code runs them**

To look at an edit or command before Claude Code carries it out, switch to the permission mode where most actions wait for your approval, which is called Manual mode. There are two ways in. Press `Shift+Tab` during a session until the cycle of modes reaches Manual, or run `claude --permission-mode manual` from the shell when starting. The safety comes with a trade-off. Nothing progresses when you step away, and by around the tenth prompt people tend to approve requests they haven't read.